**Q: New user here. I installed Claude Code globally with npm and saw a message saying it can't auto-update. What do I do, and how can I tell whether an update worked?**

Run `/doctor` inside Claude Code, which lists the fixes. The message came with Claude Code 2.1.153 (May 28, 2026), which started showing a notice when an npm global install can't auto-update. It is a one-time notice, so its absence later doesn't prove that the problem is solved.

For your second question, the same release made the `claude doctor` command show the result of your last update attempt:

```bash
claude doctor
claude --version
```

The second command prints your installed version.